**What keeps other tokens from assuming the add-in's Bedrock role**

When the Claude Office add-in calls AWS Bedrock, the role it uses should accept only tokens that Azure minted for the add-in. An audience check enforces this. The role's trust policy lets the federated Entra OIDC provider perform `sts:AssumeRoleWithWebIdentity`, subject to a `StringEquals` match between the issuer's `aud` value and the app's client ID. The claude-for-msft-365-install setup wizard calls this `aud` condition the security boundary, and it sits in the trust policy of the role named `ClaudeBedrockAccess`.

```bash
"Condition": {
  "StringEquals": {"'"${ISSUER}"':aud": "'"${CLAUDE_APP_ID}"'"}
}
```